To tie an MCP tool to the HTML widget that displays its result, the tool's config carries a `ui://` address under `_meta`:

```typescript
_meta: { ui: { resourceUri: "ui://widgets/chart.html" } },
```

In the display-only chart template of the `build-mcp-app` skill, found in the mcp-server-dev plugin of anthropics/claude-plugins-official, that line sits beside two other config fields: `description: "Render a revenue chart"` and `inputSchema: { range: z.enum(["week", "month", "year"]) }`. The whole config is the third argument, after the server and the name `"show_chart"` and before the async handler, of the call that registers the tool, `registerAppTool`.